The TRES MCP GraphQL API lets Claude generate a TRES Finance report programmatically when a user wants that. The tres-report-advisor skill in the TRES Finance plugin for Claude Code lays out three steps:

1. Call `availableReportTypes` to confirm the report exists and to get its `exportType` and `entitiesType`.
2. Call the export mutation that matches the `entitiesType`.
3. Poll the `report` query until `status=DONE`, then use the `link` field.